`CLAUDE_CODE_DISABLE_NONESSENTIAL_TRAFFIC` reaches a little beyond network traffic. Besides disabling things like auto-updates and telemetry, this Claude Code environment variable, set to any non-empty value, stops the background runs of plugin `command` sources. Those runs are local commands, not network requests, but they can trigger dependency installs, which is why the variable includes them.

```bash
export CLAUDE_CODE_DISABLE_NONESSENTIAL_TRAFFIC=1
claude
```